A curriculum specialist supports schools in several states and asks how Claude decides which earlier skill a struggling student is missing when each state numbers and words its standards differently.

In Anthropic's `k12-lesson-differentiation` skill, the math reference has Claude first determine which framework the teacher's standard belongs to, then run a three-step fallback chain and stop at the first step that yields a result. Step one is a lookup in the Learning Commons Knowledge Graph for a predecessor standard in the teacher's own framework. Step two is a partial match: the closest Common Core (CCSS) prerequisite standard or standards, presented as a proxy because the framework has no exact equivalent. Step three applies if no CCSS analog exists, and describes the prerequisite in plain language: "Prerequisite concept: [description] — specific standard not available for this state framework."